Does the server need a second way to sign in just to reach the cloud's secret storage? An architect planning a drone-survey product asks this while comparing three clouds for its report-writing agents.

On self-hosted Claude Managed Agents, the secret store (the secret manager configured in `secret_store`, which holds the secrets of vault credentials) uses the authentication that the server applies elsewhere on the same cloud:

* **AWS Secrets Manager and Google Cloud Secret Manager:** the server authenticates to AWS and Google Cloud as it does for inference.
* **Azure Key Vault:** the server authenticates with Microsoft Entra ID, as it does for Microsoft Foundry.

Authentication is only half of the job. The identity that the server runs as must still be granted access, with the file for that secret manager in the archive's `iam/` directory. HashiCorp Vault differs: it needs one of `approle`, `kubernetes`, or `token_file`.